**Lab exercise: declare two input documents and observe the report**

*Goal:* learn how input artifacts behave in reports from the Claude API `/claude-api hillclimb` workflow, which tunes a Claude-powered app through repeated eval runs. You need one PDF of about 300 KB and one of about 9 MB.

**Step 1.** Save both under `baseline/inputs/`. Input documents and images are declared on the case's row in `results.jsonl`, the file with one line per case per rep:

```json
{"prompt_id":"case_1","rep":0,"prompt":"...","model":"claude-opus-5-6",
 "attachments":[{"kind":"pdf","ref":"baseline/inputs/case_1.pdf","alt":"short manual"}]}
{"prompt_id":"case_2","rep":0,"prompt":"...","model":"claude-opus-5-6",
 "attachments":[{"kind":"pdf","ref":"baseline/inputs/case_2.pdf","alt":"long manual"}]}
```

**Step 2.** Open the full report's Transcripts tab. The slot for an input artifact is above the first user turn.

**Step 3.** Compare the two cases. The 300 KB file falls under the limit of roughly 2 MB and is inlined into `report.html`. The 9 MB file exceeds it and remains a download link, a rule that prevents the report from ballooning.

**Step 4.** Look at the same run in the lite report. Neither PDF is drawn, because the lite report renders no attachments. It links the trace files, and you open each PDF from its `ref` path, as the analyzer that reads transcripts between rounds does.

**Extension.** Suppose a flow needs a display that the prebuilt full viewer does not offer. The component to change is `ArtifactView` in `report/frontend/atoms.jsx`, and `frontend/scripts/build.sh` rebuilds the viewer afterwards. The claude-api skill does not extract these frontend sources, so confirm that you have them before attempting it.